Someone who simply wants to see their own Claude API keys, or make a new one, does not need the Admin API's Retrieve API Key endpoint. Anthropic intends that endpoint for programmatic key management, and calling it takes an Admin API key. For viewing and creating one's own keys, the place to go is the Claude Console, on its API keys page.